Everything a ski-resort booking assistant produces ends up in Amazon S3 buckets that the resort group's own cloud team runs. The team would like the safety data from its Claude workspace to sit in that same cloud, and a developer wonders whether that means writing an export job.

Claude Platform has a feature for this: customer-owned storage, part of Enterprise Frontier Safeguards, which is in beta. It keeps a workspace's Sealed Safety Data in a bucket in your own cloud account. The work has three parts: create the bucket, connect it in the Claude Console, and confirm that Sealed Safety Data arrives there.

Choose the bucket with care. Using it for the first time ties the bucket, its name, its key, and its roles to that one Anthropic organization, and the tie should be treated as permanent.